`claude_plugin_created`, `claude_plugin_updated`, `claude_plugin_replaced`, `claude_plugin_deleted` and `claude_plugin_version_created` are the plugin lifecycle types in the Claude Compliance API feed (`GET /v1/compliance/activities`). They mean a plugin was created, updated, replaced or deleted, or that a new version of it was created. Two further types, `claude_plugin_enabled` and `claude_plugin_disabled`, mean a user enabled or disabled a plugin for their own account.